**`SKILL.md` frontmatter and body**

`SKILL.md`, the one required file in a custom skill for Claude, has two parts. The frontmatter, set between `---` lines at the top, names and describes the skill with `name` and `description`. Claude reads the `description` to decide when the skill applies. The body, everything below the frontmatter, holds the instructions Claude follows once it does.

```markdown
---
name: brand-guidelines
description: Apply Acme Corp brand guidelines to presentations and documents, including official colors, fonts, and logo usage.
---
Use these guidelines whenever you produce a document or deck for Acme.
```